**Q: I've been assuming the Done list in the productivity plugin works as a permanent archive of everything I've completed. Is that how it's meant to be used?**

No, it is meant to be short-lived. Among its conventions, the task-management skill in Anthropic's productivity plugin says: "Keep Done section for ~1 week, then clear old items". A finished task moves into the Done section of `TASKS.md` with its box checked, its text struck through and a completion date added. Under this convention it stays for about one week, after which old items are cleared. The one-week figure is approximate, as the tilde in "~1 week" shows.